**How to turn a suspicion about plugins into evidence**

You maintain a desktop assistant on the Claude API that uses Claude Fable 5.1, and you suspect that plugins connecting mid-chat invalidate earlier reasoning. Under preserved thinking, each `thinking` block's `signature` records the `system` prompt, the set of `tools` and the messages before it, so a changed tool set is an edit.

**1. Collect leads (optional).** The preserved thinking migration workflow includes a repository scan:

```text
python3 shared/preserved-thinking-migration/prefix_diff.py --scan path/to/repo
```

Output is a list of `file:line` locations grouped by cause. The group for tool lists mutated after session start is the one you want. The others cover prompt builders with timestamps or environment reads, message slicing, rebuilt opening messages, trimmed tool results, regex-stripped reminder tags, filtered thinking blocks, round trips through your own message model, media caps and URL re-signing.

**2. Read the tool declaration yourself.** Do this even when the scan is silent, since its regex patterns cannot know every way of writing an edit. Ask whether `tools` depends on live state, such as connected MCP servers, plugins, permissions or a feature flag, so that the second request can differ from the first. Check descriptions and schemas for dynamic values too.

**3. Confirm.** A lead becomes a finding only after the pair diff or the API's response supports it. The pair diff compares consecutive captured requests:

```text
python3 shared/preserved-thinking-migration/prefix_diff.py captures/conversation-0001.jsonl
```

A dynamic description shows up in an attribution line such as this one:

```text
tools: lookup_order description changed at char 23: "...order by id." -> "...order by id. Today is 2026-09-02."
```

If the pair reports zero replayed thinking blocks in the later request, it proves nothing about preserved thinking. Where the diff and the API disagree, the API's response is the authority.